When a coding agent works from a vague requirement, what it builds can differ from what the developer intended. One response is to make the hard decisions earlier, converting the requirement into a structured, reviewable plan ahead of execution by coding agents. CodeRabbit took this route after seeing that most issues in AI-generated code traced back to such misalignment, and the result is the orchestration layer that it built on Claude.